**Q: I set `CLAUDE_CODE_EXPERIMENTAL_AGENT_TEAMS=1` and my script runs Claude Code with `-p`, but no teammates ever start. What did I misconfigure?**

Your setting is fine, and the mode is the obstacle. Spawning teammates for Claude Code's experimental agent teams requires an interactive session. The `-p` flag puts Claude Code in non-interactive mode, where Claude doesn't spawn teammates, and Agent SDK sessions fall under the same rule. In those sessions, a subagent that Claude names runs as an ordinary subagent even though agent teams are enabled. To get an actual team, with a lead and teammates that message each other directly, start Claude Code interactively with the variable set.